Observability for developers building connectors is a Claude feature, shipped by Anthropic in 2026, that gives each connector published in Claude's connectors directory a dashboard. The dashboard shows how the connector performs across Claude product surfaces. With it, developers can track adoption, diagnose errors and latency, and break down usage by product. The directory lists Model Context Protocol (MCP) servers.